A guardrail can be built by letting one model answer user queries while a second model checks for inappropriate content. Similarly, an automated evaluation of model performance can assign each aspect being judged to its own call. Anthropic's "Building Effective AI Agents" guide cites both cases as places where running calls in parallel proves useful, and it groups them under the parallelization approach it calls sectioning.